**Asking a GKE cluster which sandbox API versions it has stored**

Whether a Google Kubernetes Engine (GKE) cluster still holds the Agent Sandbox `v1alpha1` API is recorded on its custom resource definitions (CRDs). An operator of self-hosted Claude Managed Agents who is deciding on a move to `v1beta1` reads one field from four of them:

```bash
kubectl get crd <name> -o jsonpath='{.status.storedVersions}'
```

Run it with `sandboxes.agents.x-k8s.io`, `sandboxclaims.extensions.agents.x-k8s.io`, `sandboxtemplates.extensions.agents.x-k8s.io` and `sandboxwarmpools.extensions.agents.x-k8s.io`. Only the first name lacks `extensions`. The field is `.status.storedVersions`, and it covers the cluster side only. Sandbox chart installs are checked separately.